# Quiz: which of these message lists will the Claude API handle correctly?

In on-demand compaction (Claude API beta), a summarization request returns a signed `compaction` block that substitutes for the messages sent. Suppose that request carried `user 1`, `asst 1` and `user 2`, and block A came back. Each list is a candidate `messages` array for a later request sent with the required `compact-2026-09-04` header.

1. `[block A as an assistant message, asst 2, user 3]`
2. `[user message containing block A first and then the text of user 3]`
3. `[user 1, block A, user 3]`
4. `[block A, user 2, asst 2, user 3]`
5. `[block A, block B, user 7]`, where B came from compacting a history that began with A

## Answers

1. **Correct.** `asst 2` answers `user 2` and arrived while the summary was being written, so A does not cover it. It stays unchanged behind the block. Consecutive `assistant` messages are acceptable because the block still leads. Compaction in the background relies on this arrangement.
2. **Correct placement.** The block may be the first content block of the first message, in either role, rather than a separate message shaped like `{"role": "assistant", "content": [{"type": "compaction", "content": "...", "signature": "..."}]}`.
3. **Rejected.** A summarized message ahead of the block produces a 400 error, `compaction_block_misplaced`.
4. **Wrong, possibly without any error.** `user 2` was summarized, yet the API sends it to Claude again. On models with preserved thinking, a leftover like this invalidates thinking already in the leftover messages and in what follows, including `asst 2`.
5. **Wrong.** Each request carries exactly one block. B already summarizes A's summary and the turns after it, so A is dropped and the list becomes `[block B, user 7]`.